At a logistics startup, Hana has been told to connect the shipment database to Claude using the open standard that her colleagues keep mentioning. She has never built either side of such a connection and wants guided lessons.

The standard is MCP, the Model Context Protocol, and the Claude Academy course "Building with the Claude API" devotes its "Model Context Protocol" module to it. The module starts with Introducing MCP, MCP clients and Project setup. It moves on to Defining tools with MCP, The server inspector and Implementing a client. Two lessons then handle resources (Defining resources and Accessing resources), and two handle prompts (Defining prompts and Prompts in the client). Hana therefore meets tools, resources, prompts and the client in one module at academy.claude.com, which closes with a "Quiz on Model Context Protocol".